**Q: Monitoring tools in Claude Tag. Which ones have setup instructions?**

Three monitoring services have connection guides for Claude Tag: Datadog, Sentry and PagerDuty. Each has its own guide (Connect Datadog, Connect Sentry and Connect PagerDuty) covering the dedicated account to create, the credential to enter in the connect form, and the **Allowed websites** value, which is the URL to allow. Use a dedicated account for Claude and not a personal login, because every member of a channel where the connector applies can reach what that account reaches. A monitoring tool without a guide can still be added as a custom connector or a custom MCP server if it has an API.